**`conformance: off_format`**

`conformance: off_format` marks a supplier bid that fell short of the mandated response format, in the supplier-bid contract of Anthropic's claude-for-manufacturing plugin. The `supplier-quote-request` comparison lists such a bid together with its `fields_missing`, and a restatement request is drafted. An excerpt from the contract's worked example, with the list shortened:

```yaml
conformance: off_format
fields_missing:
  - "currency"
  - "minimum order quantity"
  - "price validity"
restatement_requested: true
```